# Glossary: bearer tokens and short-term keys on Claude Platform on AWS

**Bearer authentication.** The credential is sent as an `Authorization: Bearer` header. The Claude Platform on AWS SDK client (in beta) authenticates this way when it resolves an `api_key` argument or the `ANTHROPIC_AWS_API_KEY` environment variable.

**SigV4 authentication.** Each request is signed with AWS Signature Version 4. The client does this when its credential is an explicit access key and secret key, a named `aws_profile`, or the default AWS credential provider chain.

**Console-generated key.** A long-lived API key provisioned in the AWS Console.

**Short-term API key.** A time-limited token derived from AWS credentials and presented as `Authorization: Bearer <token>`. It suits cases where one process holds AWS credentials and a different process calls the API: an LLM gateway, a serverless function, or a tool that accepts bearer tokens but cannot do SigV4. If the caller can mint the token itself, it already has what SigV4 needs, and SigV4 is usually less work.

**Token-generator library.** An AWS-published library that produces short-term keys. Versions exist for JavaScript, Python and Java, and each obtains AWS credentials from the standard provider chain.

**Token lifetime.** Twelve hours unless something shortens it. The cap is the smallest of three values: the duration requested, the expiry of the underlying AWS credentials, and 12 hours. Credentials that expire in one hour cannot yield a token that outlives them.

**Generating principal.** The IAM identity whose credentials were used to create the token. It must be allowed `aws-external-anthropic:CallWithBearerToken`, and it must also hold the permissions of a SigV4 caller, among them `sts:GetWebIdentityToken` and `sts:TagGetWebIdentityToken`.